**Q: I keep trimming my `/goal` text in Claude Code to fit 4,000 characters. Any way around that?**

Update, because that limit is out of date. Claude Code 2.1.354 (December 21, 2026) raised what `/goal` takes to 8,000 characters, up from 4,000. The release improved the command in two other ways. Claude stops sooner once the goal is met. It also says when only a limit ended the goal, so if you wrote something like "or stop after 20 turns" and the turns ran out, you're told that the limit was the reason. Run `claude --version` to check that you have 2.1.354 or later.